**Git version floors by runner flag**

Three flags on the Claude Code self-hosted runner (public beta on Team and Enterprise plans) set a minimum Git version for the runner host:

- `--configure-git`: SSH commit signing requires Git 2.34 or later.
- `--use-anthropic-git-proxy`: this flag requires Git 2.32 or later.
- `--push-outcome-on-release`: resuming sessions from the branches it pushes requires Git 2.29 or later.

If you omit all three and manage git identity yourself, Git 2.24 is sufficient. A runner behind a self-hosted Agent Proxy should also be checked against the Agent Proxy's runner requirements for git version.